`anthropic.NewClient` is sensitive to argument order when it receives both a `bedrock.With...` or `vertex.With...` option and `betafallback.BetaRefusalFallbackMiddleware`, the Claude Go SDK middleware that provides a fallback model after a Claude Fable 5.2 (`claude-fable-5-2`) refusal. The middleware works only ahead of that option. Behind it, or attached to an individual call, it has no effect and produces no error.

```go
client := anthropic.NewClient(
    option.WithMiddleware(betafallback.BetaRefusalFallbackMiddleware(...)), // first
    // bedrock.With... option second
)
```